Checking a pitch deck for problems can be requested with the words "Review this pitch deck for errors, inconsistencies, and missing data". Comparing one company with its peers can be requested as "Run a comparable company analysis for Stripe against public fintech peers". Those two requests carry the labels Deck Review and Comps Analysis, and they are given as example prompts for the Claude marketplace plugin named Financial Analysis.